How can the maintainer of a parking-permit help bot tell whether Anthropic can actually use the Google Cloud KMS key he just added in the Claude Console? His plan was to attach it to a workspace and see what happens.

Claude Platform has a check for this in its customer-managed encryption keys (CMEK) setup, and it comes before attaching. On the Data retention page, he finds the key in the **Encryption keys** list and clicks **Verify** next to it. **Connected** means the check passed. **Connection failed** means it did not, and CMEK troubleshooting is the next stop.

One known cause of failure is a missing label: the key must have `anthropic-org-<ORGANIZATION_UUID>` set to `true`, with the Anthropic organization ID in lowercase. His attach-first plan is risky, because an attached key can't be removed from the workspace or replaced.